**Q: Should I write a file watcher so that my Claude API client notices when the mounted identity token changes?**

You don't need one. In Workload Identity Federation, the Anthropic SDK swaps a JWT from your identity provider for a short-lived Anthropic access token, and `ANTHROPIC_IDENTITY_TOKEN_FILE` names the file that holds the JWT. The SDK reads that file again on every exchange instead of keeping the contents from startup, so each refresh presents whatever token is on disk at that moment.

Rotated projected tokens are picked up automatically as a result. Kubernetes service-account tokens, for example, rotate well before their `exp` (expiry) claim. One condition applies: a JWT that carries a `jti` claim is single-use by default, so the file must hold a new token before each refresh.